sf-diagram is the diagramming skill of the Cirra AI Salesforce Admin plugin, which is listed in the Claude marketplace. It creates Salesforce architecture diagrams using Mermaid, with ASCII as a fallback format. The listing suggests using it when visualizing subjects such as OAuth flows, data models (ERDs), integration sequences, system landscapes and role hierarchies.